# Worked example: reading the last response of a Programmatic Tool Calling run

Programmatic Tool Calling (PTC) on the Claude API lets Claude write code that calls tools from inside the code execution environment, so tool results can be filtered before they reach the model's context window. A Claude Cookbook tutorial published November 24, 2025 ran a Python PTC agent on `claude-sonnet-4-6` against a mock expense API to find engineers who overspent their Q3 travel budget. Its last API response shows what a finished PTC run looks like.

**Stop reason and layout.** The response ended with stop reason `end_turn` and held two content blocks. Block 1 was a Code Execution Result, marked as a success with exit code 0, containing the stdout of the code Claude had written. Block 2 was text, in which Claude summarized the findings.

**Block 1.** No raw expense line items appeared in stdout. Each over-budget employee got a four-line entry with name and ID, limit, spending and overage:

```
Alice Chen (ENG001)
  Budget Limit: $5,000.00 (Standard)
  Travel Spending: $9,177.88
  Exceeded By: $4,177.88
```

Carol White (ENG003) and Grace Taylor (ENG007) followed in the same format, over by $1,483.49 and $289.35.

**Block 2.** The summary from `claude-sonnet-4-6` restated those figures for all three people and added that each was on the standard $5,000 quarterly budget with no custom exception.

**Token count.** This response used 5,611 input tokens and 205 output tokens, 5,816 in total. That figure is small next to the underlying data, since the mock `get_expenses` function can return several hundred records per employee, each carrying metadata such as receipt URLs, approval chains and merchant details.